# Help desk thread: "The message is listed in our Safety Case, but I get a 404"

*Platform: Claude Platform. Feature: message reads in the Safety Cases API (beta, part of the Compliance API).*

**Analyst:** Anthropic sent us a Safety Case with three flagged messages. My access token read two of them. The third gives a 404.

**Platform engineer:** An access token has two restrictions. The message has to be listed in one of our Safety Cases, and yours is. The other restriction concerns user profiles. Was that message sent with one?

**Analyst:** It was.

**Platform engineer:** Then no access token can read it, and 404 is the expected result. If the workspace has a Case bucket, Anthropic writes the Transcript file for that message there.

**Analyst:** Is there any way through the API?

**Platform engineer:** Some Enterprise Admin API keys can read user-profile messages, in some organizations. If we hold such a key, put the message's user profile ID in the `anthropic-user-profile-id` header. The ID has to be the right one. Omitting it returns a 404, and so does the ID of a different user profile.

**Analyst:** That worked with the key. I set the header as a default on my client and reread all three. Now the first two return 404.

**Platform engineer:** Those two have no user profile, so the header must be absent. With that key, sending an ID on a read of a message without a user profile returns a 404. Decide per message: the matching ID when the message has a user profile, and no header otherwise.

**Analyst:** I removed the default and set it only for the third message. All three reads succeed.